A construction-estimating app has a script that flags a customer as qualified for zero data retention (ZDR) whenever either the web domain or the company name appears in Anthropic's file. Its developer wonders whether any hit is enough.

Matching against the ZDR eligibility list on Claude Platform has three outcomes. When the domain matches, the customer is eligible only if the legal name on the list is the company holding the agreement with the app's vendor. If it isn't, that customer is not eligible through the list. When only the legal name matches, the customer is eligible after the vendor verifies that it is the company with the agreement. When nothing matches, the customer is not eligible through the list.

Unmatched customers still have two routes. The vendor can apply any criteria that Anthropic approved in writing, and it should check them again when a new list version appears.